Unclassified transactions, a count of transactions per classification type, the biggest transactions in fiat terms, the overall count and date range, and, if applicable, total realized gains or losses are the items reviewed in TRES Finance transaction exports. Cost Breakdown, Realized Gains & Losses and Transaction Ledger are the three reports in this family. The review is specified by the tres-report-analyzer skill in the TRES Finance plugin for Claude Code.